**Choosing a wait strategy in a Managed Agents retry loop**

A retry loop has to decide how long to pause before its next attempt. With the beta Claude Managed Agents API, the answer depends on why the call failed. Where the caller sent too many requests, the timing is read from the rate limit headers; this failure is `rate_limit_error`, status 429. Where the service itself is overloaded for the moment, the loop uses backoff; this one is `overloaded_error`, status 529.